**Q: Suppose I insist on summarizing client-side. What should the next request to Claude Fable 5.1 actually contain so thinking blocks don't break?**

One approach that works is a full replacement. The new history holds a single summary message plus the new user turn, and nothing else from the old conversation.

The reason is the Claude API's prefix check, which passes a thinking block only while the system prompt, tool list, and earlier messages before it are unchanged. A full replacement carries no thinking blocks forward, so there is nothing left to fail that check. Claude Fable 5.1 then thinks afresh on the compacted conversation. Contrast this with summarizing older turns in place while keeping later ones: that change fails the prefix check and invalidates the prompt cache from the changed point onward.